A beekeeping coach keeps a season-long chat with each hobbyist. Its developer delivers seasonal rules as `role: "system"` entries late in `messages`, known as mid-conversation system messages, expecting cheaper requests. Input costs keep climbing with every turn anyway.

The requests never asked for caching. Prompt caching in the Claude Messages API is opt-in: without a `cache_control` field, nothing is cached and every request pays the regular input token price for the full conversation. No cached prefix exists for the appended message to protect. Either an explicit breakpoint or the top-level field for automatic caching turns it on. In the Python SDK:

```python
client = anthropic.Anthropic()

response = client.messages.create(
    model="claude-opus-5-6",
    max_tokens=1024,
    cache_control={"type": "ephemeral"},
    messages=[
        {"role": "user", "content": "Should I add another box to the hive?"},
        {"role": "system", "content": "It is now swarm season in the user's area."},
    ],
)
```

Cache hits also need the conversation to reach the minimum cacheable prompt length, which this short sample does not.